The resource table for drugs and biologics in the clinical-trial-protocol skill (Anthropic's anthropics/healthcare repository) groups FDA material under the IND (Investigational New Drug) process and four application pathways. Those pathways are the NDA (New Drug Application), the ANDA (Abbreviated New Drug Application, used for generic applications), 505(b)(2), and the BLA (Biologics License Application). Among the 505(b)(2) entries is FDA guidance on determining whether to submit an ANDA or a 505(b)(2) application, which the table marks as pathway selection guidance.